**A bare `host:port` proxy value works in some Claude Code sessions**

You may notice that a cron job, an SDK, or Claude Desktop starts Claude Code successfully with a proxy written as only a host and port. Those launches have no terminal on standard input or standard output, and from v2.1.327 onward Claude Code lets some such starts proceed when the proxy value is missing its `http://` prefix. That leniency covers only some starts, so don't depend on it. Give the `HTTPS_PROXY` variable a whole URL including the scheme, for example `http://proxy.example.com:8080`.